**Who AI Fluency for Scientists (beta) is for**

AI Fluency for Scientists (beta), a Claude Academy course, is intended for working scientists in the life sciences. That audience covers bench scientists, computational scientists and clinical scientists. The course sets no prerequisite in AI, so learners can begin without any previous AI experience.